**Q: I just added a flow to my shopping agent with the commerce-builder plugin. Does the command write any tests, and where do they go?**

It writes a small starter set. `/add-commerce-flow` is a command of the commerce-builder Claude Code plugin in the GitHub repository anthropics/commerce-agents, and it adds one shopping or merchant flow to an existing agent. In Step 4 it tells Claude to write a few eval cases for that flow into the project's `evals/` directory, against the ids in your own catalog. The shape of a case is defined in the plugin's commerce-evals skill. The full suite comes from a separate command, `/author-commerce-evals`, which builds a runner, the first ten cases against your catalog, and a replay gate for CI.